"It opens fine on my laptop, so the website can't be the problem," Tomasz tells his teammate. He runs infrastructure for a logistics startup and is trying to publish its shipment-tracking MCP server, but the login ends with `token exchange failed with status 401`.

His laptop test proves less than he thinks. With HTTP authentication for the official MCP Registry (in preview), `mcp-publisher login http` makes the Registry fetch `/.well-known/mcp-registry-auth` from its own infrastructure on Google Cloud. A request that succeeds from his machine does not establish that the Registry can reach the file.

Tomasz should look at edge rules: a WAF or bot-management rule that challenges non-browser clients, a geo-block or IP allowlist that excludes Google Cloud ranges, or an unreachable `AAAA` record. The login error carries the Registry's own fetch failure, such as `HTTP 403: failed to fetch key from ...`. He lets plain HTTPS clients through on that path, serves it without redirects, and retries.